**If a tool call needs approval at 3 a.m. in a scheduled Claude Managed Agents run, it just times out eventually, doesn't it?**

It does not. Nobody streams a scheduled session, so a paused call (`evaluated_permission: ask`) would wait indefinitely. Two pieces of code cover this:

1. **A `session.status_idled` webhook handler**, with its URL registered in Console. It lists the session's events and answers each paused call with `user.tool_confirmation`. Deny by default unless the user has given a rule for allowing the call.
2. **A timer.** With async tools that webhook might not come, so also list the events of `running` sessions periodically.

Since both paths can see the same paused call, make sure that each call is answered once.